**Q: Does Anthropic have any kind of framework for how a company's use of Claude Cowork should grow over time?**

Yes. Anthropic's guide "Deploying Claude across your organization" sets out a maturity model that pictures Claude Cowork adoption as a ladder with five levels, numbered Level 0 through Level 4. At the bottom, Cowork is used for chat questions and answers. The higher levels move through building things, turning a task into a skill, bundling and scheduling skills, and finally giving each department its own plugin. Two points shape how the ladder is meant to be read: every rung builds on the one beneath it, and nobody is expected to jump straight to the top.